The README of the `openshell-policy` quickstart (anthropics/claude-quickstarts) argues that one shared `policy.yaml` for NVIDIA OpenShell sandboxes stops being enough when a second kind of Claude Managed Agent arrives. It names three gaps. A person must decide what each kind may reach. Some mechanism must hold every sandbox to that decision, "including the ones that were edited by hand at 2 a.m." Operators also need a method for finding out what a new agent needs that is not "open everything and read the logs".